A product designer drafted some naming ideas in an incognito chat on her laptop, restarted Claude, and found the conversation gone. She uses Claude Desktop on 3P, where incognito chats stay out of history, memory, and search.

The deletion is expected. An incognito chat on the user's computer is deleted when Claude quits or restarts. After a crash, the deletion happens when that user starts Claude again. A chat is also deleted after 30 unused days, or after the period in `chatSessionRetentionDays` if the administrator has set that key. Anything she wants to keep has to be copied out first.

Disabling the feature rescues nothing. Turning off the managed-configuration key `incognitoChatsEnabled` stops new incognito chats, and existing ones are still deleted.